**Q: I remember the NetSuite listing in the Claude marketplace having about five tools. Is that the right count?**

No, the count is higher. The NetSuite listing in the Claude marketplace names 17 tools, and every one of them begins with the prefix `ns_`. The list opens with `ns_createRecord` and closes with `ns_prompt_library_app`. Between those two are names such as `ns_getSubsidiaries`, `ns_runReport`, `ns_runSavedSearch` and `ns_runCustomSuiteQL`. Since the prefix is shared by all 17 without exception, a tool name that lacks `ns_` is not one of those shown on the NetSuite listing.